# Worked example: reading a `server-card/check` report

A developer serves an MCP Server Card locally. A Server Card (SEP-2127) is the JSON document at `<mcp-url>/server-card` that gives a remote server's URL, headers and protocol versions. Besides connecting from a card with `--server-card`, the MCP Inspector CLI can test how it is hosted:

```bash
mcp-inspector --cli --method server-card/check http://localhost:3000/mcp/server-card
```

An excerpt of the report:

```text
11 passed · 1 warning · 1 failed · 1 skipped

Document
  ✓ Media type         application/mcp-server-card+json
  ⚠ HTTPS              Served over plain HTTP: local development only

CORS on GET
  ✗ Expose-Headers     Missing ETag, so browser clients can't revalidate

Consistency
  – Live connection    Connect to compare the card with the live server
```

The full report has five groups. Document covers reachability, validity against the v1 Server Card schema, the media type and HTTPS. CORS preflight and CORS on GET cover cross-origin access. Caching looks at `Cache-Control`, `ETag` and a 304 on revalidation. Consistency comes last.

The warning marks plain HTTP. Like a wrong media type or a different `Cache-Control`, it would not fail the run on its own.

The failure decides the outcome. The server doesn't expose `ETag` to browsers, and one failed check is enough for exit `15`, `server_card_check_failed`.

The skip is expected. This method never connects, so the CLI always skips Consistency, and it has no equivalent of the web client's browser probe.

To keep a copy, the developer redirects stdout, since `--output` is refused for this method.